# Design note: department-scoped Claude smart reports

**Goal.** Find recurring friction and repeated work in how each department uses Claude. Smart reports, a Claude Enterprise feature we have enabled, name friction that appears across many sessions, which a connector or setting can often fix in minutes of admin time. They also flag patterns a team keeps reinventing, with a starting prompt for a shared skill, and surface sessions others can copy. Scoping to a functional team yields clusters specific enough to act on.

**Data design.** We send two attributes through SCIM, our identity provider's provisioning sync, using the enterprise extension: `urn:ietf:params:scim:schemas:extension:enterprise:2.0:User:department` and `urn:ietf:params:scim:schemas:extension:enterprise:2.0:User:costCenter`. Updates keep their current structure and gain these attributes:

```
{
  "schemas": ["urn:ietf:params:scim:api:messages:2.0:PatchOp"],
  "Operations": [
    { "op": "replace", "path": "urn:ietf:params:scim:schemas:extension:enterprise:2.0:User:department", "value": "Finance" },
    { "op": "replace", "path": "urn:ietf:params:scim:schemas:extension:enterprise:2.0:User:costCenter", "value": "CC-1234" }
  ]
}
```

**Naming decision.** The filter displays the value exactly as sent. Departments therefore go as names ("Finance"). Cost centers go as codes only because we want the codes shown.

**Report procedure.** An Admin clicks "New report" in Analytics > Smart reports (claude.ai/analytics/insights), names it, and selects the department, date range, and products. After previewing the number of sessions to be sampled, the Admin uses "Add files" for documents that help Claude tailor the report and chooses recipients. The last choices are a template, questions, and any custom insights (per-session questions whose answers are counted), followed by "Create report."

**Constraints.** A report covers at most the last 28 days. The organization gets up to 10 reports per month at no charge, resetting on the first day of the next calendar month, so eight departments with one report each leaves two spare.